**Briefing: the interview guide from the job-post-builder skill**

This briefing covers the sample interview guide in the worked example for job-post-builder, a skill in Anthropic's Small Business plugin. The guide, `Senior-PM-Interview-Guide.docx`, was written for an invented Senior Product Manager (PM) opening on a payments team and follows `interview-guide-structure.md`.

**Contents.** A one-paragraph role summary reminds interviewers what they are assessing. A stage map lists each stage, its interviewer and its competency. Each interview stage then has its own section, and the guide ends with a scoring rubric and a debrief guide.

**Stage 1, recruiter screen.** The recruiter assesses communication, baseline fit and logistics. Questions cover the candidate's career narrative along with compensation, start date and remote setup.

**Stage 2, hiring manager deep-dive.** This round examines roadmap ownership, payments context and prioritization under constraints. It uses 5–6 behavioral questions, and each one has 2–3 follow-up probes.

**Stage 3, senior PM panel.** The two panelists divide the round by competency. Panelist A owns product judgment, meaning how the candidate makes tradeoffs. Panelist B owns cross-functional collaboration, meaning how the candidate works with engineering and design. Questions are assigned in advance so that the candidate isn't asked the same thing twice.

**Scoring.** The rubric uses 1/3/5 anchors, which are descriptions attached to those scores. They are written specifically for a payments PM role and are not generic. For "Ownership", a 5 means the candidate proactively identified a checkout failure mode no one asked them to track, drove the fix and documented it for the team.

**Debrief.** Interviewers share their scores before any discussion, and the debrief concentrates on scores that diverge.